Claude Sonnet 5, set through the `default_sonnet_model` input, has two jobs in the Claude Security Plugin's GitHub Action on a cloud provider. It runs supporting steps, and it runs auto mode's classifier, the component that checks the commands a scan issues. The classifier needs Sonnet 5 even if `default_sonnet_model` names a 5.5 model. The Google Cloud sample sets the input this way:

```yaml
          default_sonnet_model: claude-sonnet-5
```